Halfway through adding terminal tracing to a fishing-forecast tool, a Python developer is stuck on import errors. A colleague sent her the lines that set up the tracing but cut off the top of the file, and she has been guessing which module holds each class.

Printing the Anthropic SDK's OpenTelemetry spans (records of each request) to the console takes five names from four modules:

```python
from anthropic import Anthropic
from opentelemetry import trace
from opentelemetry.sdk.trace import TracerProvider
from opentelemetry.sdk.trace.export import ConsoleSpanExporter, SimpleSpanProcessor
```

`Anthropic` is the client and lives in `anthropic`. The `trace` module comes from `opentelemetry` and supplies `trace.set_tracer_provider(provider)`. `TracerProvider`, the object that creates spans and passes them to an exporter, is in `opentelemetry.sdk.trace`. The remaining pair, `ConsoleSpanExporter` and `SimpleSpanProcessor`, share `opentelemetry.sdk.trace.export`. If her project lacks the OpenTelemetry SDK, `pip install opentelemetry-sdk` adds it.